An architecture firm replies to its drawing-annotation vendor with nothing but a key name, and the vendor's developer needs to tell them what is missing. The firm uses Azure and wants to hold its own encryption key for the Claude Platform product.

With Enterprise Frontier Safeguards (EFS), a customer using Azure Key Vault follows Anthropic's Azure guide for customer-managed keys. Where that guide adds the organization tag, the firm also adds the tag `anthropic-efs-user-profile`. Its value is the firm's user profile ID with capitals kept, so `uprof_011CZkZCu8hGbp5mYRQgUmz9` is entered exactly like that. The lowercase rule belongs to the Google Cloud KMS label, not to this tag.

Three values go back to the vendor: the vault URI, the key name and the tenant ID. The vendor confirms that the tenant belongs to the firm before registering the key.